Four current Claude models have the same 1M-token context window and 128K max output but carry different base prices per million tokens.

| Model | Input | Output |
| :---- | :---- | :---- |
| Claude Fable 5.2 | $8 | $40 |
| Claude Opus 5.6 | $4 | $20 |
| Claude Sonnet 5.6 | $2 | $10 |
| Claude Haiku 5.5 | From $0.10 | From $0.50 |

The Claude Haiku 5.5 figures are starting prices, which the word "from" signals.